**`client.organization.telemetryDestinations.workspaces.list`**

`client.organization.telemetryDestinations.workspaces.list(destinationID, { ...params })` lists the workspaces of a telemetry destination in the Anthropic TypeScript SDK. The destination ID is the first argument, and a params object follows it. Behind the method is GET /v1/organizations/telemetry_destinations/{destination_id}/workspaces, and the value it returns is a `TelemetryDestinationWorkspacesPageCursor`.

```ts
// Returns TelemetryDestinationWorkspacesPageCursor
const workspaces = await client.organization.telemetryDestinations.workspaces.list(destinationID, { ...params });
```